**What it takes to give Claude one more capability**

To extend a working Claude tool-use application with another tool, meaning a function Claude can ask your code to run, three things must exist. The function needs an implementation, Claude needs the tool's schema so that it knows the tool is available, and the dispatcher needs a branch that runs the function. This assumes the core tool-handling infrastructure is already built. In the Python code from Claude Academy's Vertex AI course, the schema joins the `tools` list in `run_conversation`, and the branch belongs in `run_tool`.

```python
# run_conversation: schemas
response = chat(messages, tools=[
    get_current_datetime_schema,
    add_duration_to_datetime_schema,
    set_reminder_schema
])

# run_tool: a new case
    elif tool_name == "add_duration_to_datetime":
        return add_duration_to_datetime(**tool_input)
```